**Is the Claude Tag API generally available yet?** *A colleague told me it's GA and open to everyone. I want to confirm before writing a design doc that depends on read-only mode.*

Your colleague is mistaken on both points. The Claude Tag API is in beta, and access is limited to Claude Enterprise organizations. Its beta header is:

```
experimental-claude-tag-2026-10-21
```

Claude Tag read-only mode is documented as part of that same API. It is the organization setting that makes claude.ai and Slack refuse most manual changes to Claude Tag, so that scripts or Terraform configuration calling the API become the main source of settings. Your design doc should record both the beta status and the Claude Enterprise requirement.